A group that wants to hand Claude tasks and direct its work jointly from a Slack channel might first consider Claude Code Projects, the public beta (Pro, Max, Ultra, Team, and Enterprise plans) where Claude starts a thread for each task in one conversation. Something else suits that shared Slack workflow better than a project does, and its name is Claude Tag.